**Q: I have a pile of meeting notes and a couple of documents. If I run them through Plus AI MCP in Claude, I get a real PowerPoint file at the end, right? One I can still edit?**

Yes. Plus AI MCP, the Plus AI plugin on the Claude marketplace, turns documents, notes and source material into decks from within Claude. The presentations it creates are native PowerPoint files in PPTX format. For output there are two export options: an editable PowerPoint file, which suits your case, or a PDF file. Creating the deck requires a connected Plus AI account with eligible access, and it uses your Plus AI credits.